A computer science student named Priya is reading an example server for a course project. Nearly every tool in it mirrors an API call, but one does not, and she asks why it exists.

The tool is `wait_for_idle` in Anthropic's MCP server quickstart for Claude Managed Agents (`managed-agents/mcp-server-typescript`). Of the server's nine tools, eight wrap endpoints one to one, and this is the only shim.

It exists because two communication styles do not match. MCP, the protocol Claude uses to call the tools, is request/response: one call, one answer. A Managed Agents turn completes over SSE (server-sent events), a stream that arrives over time. Something has to stream to idle inside a tool call, and `wait_for_idle` does that job. The frontend Claude calls `send_message`, then `wait_for_idle`, which blocks until the managed agent finishes so that the reply can be shown.